Priya, a data engineer at a retailer, has built a working connector that lets Claude query her inventory database. The code runs, but she wrote the text explaining each function in a hurry, and her failure output is still a raw stack trace. She wants guidance on the wording rather than the plumbing.

Her connector is an MCP server, built on the open standard MCP, and the functions it offers are MCP tools. Claude Academy's course "Build an MCP server" devotes a part to exactly this writing work, under the title "Write tool descriptions and error messages". It holds two lessons. "Write descriptions for your MCP tools" is the one for her hasty explanations, and "Write error messages for your MCP tools", which follows it, is the one for her stack traces. In the course order, this part comes just before "Choose what to expose".